**I'm a bit nervous about connecting Claude to real ad accounts. If I ask Social Ads by OG to build a campaign, it won't start running straight away, right?**

Right, according to the plugin's Claude marketplace listing. Social Ads by OG does operate on your live ad accounts, but new campaigns start paused. LinkedIn is handled a little differently: there, new campaigns start as drafts. The listing also says that account changes show a preview first, so you see a change before it is made. A new TikTok campaign, for instance, would begin paused, while a new LinkedIn campaign would begin as a draft.